A developer at a logistics company copied Anthropic's reference Python loop for async tools into a dispatch assistant, where route calculations take minutes. Async tools on the Messages API let an application answer a slow call with a `tool_result` whose `status` is `"running"` and deliver the outcome later. Before launch, she wants to know what the sample doesn't cover.

The loop is kept short on purpose and leaves out five areas:

1. Progress updates from running calls.
2. User messages after the first one.
3. Failed requests once the SDK's retries run out.
4. Cases for server tools, the MCP connector and programmatic tool calling.
5. Settings such as the `thinking` parameter and `fallbacks`.

Her dispatchers type follow-up questions during a calculation, so the second item is required work. She should check the other four against what the assistant actually uses.